Anthropic's xlsx skill (anthropics/skills repository) tells Claude to document every assumption and hardcoded number in a place the reader will see: a cell comment, or an adjacent cell at the end of a table. Where a real source exists, Claude cites it, following a pattern like `Source: Company 10-K, FY2024, Page 45, Revenue Note, [SEC EDGAR URL]`. Where the number came from the user, Claude says so plainly.